**Pointing Claude Code at your Foundry deployments**

After creating Opus, Sonnet or Haiku deployments in Microsoft Foundry, Claude Code needs their names so that it uses those exact versions rather than its built-in defaults. One environment variable per deployed model carries the name. If the deployments are called `claude-opus-4-8`, `claude-sonnet-5` and `claude-haiku-4-5`, the same as their model IDs, a PowerShell user writes:

```powershell
$env:ANTHROPIC_DEFAULT_OPUS_MODEL = "claude-opus-4-8"
$env:ANTHROPIC_DEFAULT_SONNET_MODEL = "claude-sonnet-5"
$env:ANTHROPIC_DEFAULT_HAIKU_MODEL = "claude-haiku-4-5"
```

Bash and Zsh users `export` the same three variables.